An infrastructure engineer lets Claude edit the configuration for his company's cloud servers. He is happy with the edits, but he wants to be the one who decides when anything leaves his machine or changes live resources.

The Scapegoat plugin for Claude includes a guard for this. Its marketplace listing says the guard blocks four kinds of action until the user types yes:

- commits
- pushes
- `terraform apply`
- remote writes

With Scapegoat added, those actions wait for his explicit approval. If he does not type yes, the commit, push, `terraform apply` or remote write stays blocked. This approval guard is one of two guards in Scapegoat's listing. The other refuses edits that cross one of the plugin's hard lines, which are rules such as "test first" and "nothing silent."